**Is Mollie actually in the Claude marketplace, and what does it claim to cover?**

Yes. Mollie has a plugin listing in the Claude marketplace on claude.com, with an "Add to Claude" link on the page. The listing describes Mollie's scope as online and in-person payments, subscriptions, funding, reconciliation and fraud prevention, and it ends that description with the line "so growth never means more providers." The plugin centres on the Mollie MCP server, the component that exposes the Mollie API to AI agents as a set of named tools. That summary of coverage is the listing's own description of Mollie.